# Troubleshooting: a Cowork reminder didn't arrive

**Applies to:** Claude Desktop deployed by an organization with its own model provider, where Claude can deliver a reminder in a Cowork task or in a project's thread.

**Was Claude Desktop closed?** For a task on your computer, the app has to be open for the reminder to come. Open Claude Desktop again, and a reminder that fell due while it was closed comes afterwards.

**Is Claude waiting for you in that conversation?** When Claude needs something from you at the due time, such as an answer to a question it asked, the reminder is held as well. You get a notification from Claude Desktop if you requested the reminder yourself. Respond to Claude in that conversation, and the reminder follows.

**Did you archive the task or thread while the reminder was held?** Archiving it before you respond makes Claude Desktop turn the reminder off.

**Has your organization turned scheduled tasks off?** For as long as they are off, the only reminder that comes is one that you set from a thread's menu. That menu option needs the project coordinator, which your organization turns on.

**Are you looking in the right place?** A reminder set from a thread's menu shows up in the project's chat, as a message from Claude in a box, so check there.

**Is this task a copy?** If Claude Desktop copied your tasks because your organization's ID changed, a reminder in a copied task waits until you have sent a message in that task.